Dmitri planned to identify his invoicing app to Model Context Protocol (MCP) servers by its bare domain, `https://example.com`. During testing he also served the app's description file over plain `http`. A colleague flags both choices in code review.

Dmitri is using Client ID Metadata Documents, the MCP authorization mechanism (version 2026-07-28) in which the `client_id` is a URL pointing to a JSON document of client metadata. Two rules govern that address. The client MUST host its metadata document at an HTTPS URL. The `client_id` URL MUST use the "https" scheme and MUST contain a path component.

A bare domain has no path, and an `http` address has the wrong scheme, so both fail. An address of this form satisfies both rules:

```
https://example.com/client.json
```

Dmitri hosts the document there and sets the `client_id` inside it to exactly that URL.